**Stopping `ant` from treating a username as a path**

Because the `ant` CLI reads a leading `@` as a pointer to a local file, a value like `@username` needs protection when it is meant literally in a Claude API request. In this content block from a `--message` value, the string is double-quoted, so it takes two backslashes:

```text
{type: text, text: "\\@username"}
```

JSON strings follow the same rule. With single quotes or no quotes in YAML, write `\@username`. Ignore the quotes that the shell puts around the whole flag value when choosing. This backslash escape works identically in a document passed on stdin.